Suppose a Privacy Impact Assessment (PIA) approved gathering location data, while the company's privacy policy lists only "we collect name, email, and payment information" and never mentions location. Data is then being collected without disclosure. This hypothetical is the example that the privacy-legal plugin's policy-monitor skill, in the anthropics/claude-for-legal repository, uses to show what it classifies as a REQUIRED update to the policy.